A missing prerequisite such as Node.js or a browser can stop a locally run Model Context Protocol (MCP) server from starting under Claude Code. To find out whether that's the trouble, launch the server by hand in a terminal. An error message will say what's absent, while a process that starts and sits waiting for input means the server is working. This check applies to stdio servers, the kind defined by a command and arguments, and the thing to run is the configured command, for example `npx -y @playwright/mcp@latest`.